**Toolset says `always_ask`, yet one tool still runs under `auto`**

Consider a toolset switched from `auto` to `always_ask` in an update that resends the tool configuration as it was read. One tool continues under `auto`, where a call can run without approval. With Claude Managed Agents in beta on Amazon Bedrock, this happens when the tool has its own entry: an entry read and sent back retains its policy, and that policy outranks the toolset's. The place to look is the tool's `configs` entry.